**`BASH_DEFAULT_TIMEOUT_MS` and `BASH_MAX_TIMEOUT_MS`**

`BASH_DEFAULT_TIMEOUT_MS` and `BASH_MAX_TIMEOUT_MS` are two Claude Code environment variables for bash timeouts that were introduced in version 0.2.108 on May 13, 2025. That release also deprecated the MCP wizard interface, the step-by-step way of adding MCP (Model Context Protocol) servers, in favor of other MCP commands. The wizard had been added in version 0.2.32 on April 2, 2025.